**Q: My Zoom meeting bot for Windows is headless, so I figured I can skip the Windows message loop. That's only for apps with a UI, right?**

No. The `zoom-meeting-sdk-windows` skill, in the partner-built Zoom plugin of Anthropic's knowledge-work-plugins repository, covers headless bots as well as desktop apps, and it calls the Windows message loop "MANDATORY" and not optional for the Zoom Meeting SDK for Windows. The reason it gives is that the SDK uses the Windows message pump to deliver callbacks. If the application never runs the loop, the callbacks are queued but never fire. The skill's Windows Message Loop guide (`troubleshooting/windows-message-loop.md`) explains why the SDK requires a `PeekMessage()` loop and how to implement it correctly.